Frightened people who go looking for a cure or treatment often land on unchecked forums and websites, and that problem led the Epilepsy Foundation to decide early on that its content would be authoritative. Two groups, the editorial board and the marketing team, must approve anything before it appears on epilepsy.com. That approval step made it possible to ground the Claude-powered assistant Sage in the site's knowledge base, which separates Sage from simply opening an AI chatbot and prompting it. This account comes from David-Alexandre Jost, the Foundation's Chief Technology and Innovations Officer, speaking in a customer Q&A with Anthropic.